Lena freelances for an online auction house. Her Windows client gets one notification whenever a presenter begins, pauses, continues or ends showing their screen, and she wants a tidy way to tell those four moments apart.

In the Zoom Video SDK that notification is the `onUserShareStatusChanged` callback. The `ScreenShareManager` example in the Zoom plugin of Anthropic's knowledge-work-plugins repository shows how to structure it. The callback returns early if the share action (the object representing one share stream) or the user is null. It then reads `getShareStatus()` and `getShareType()` from the share action and sends each of the four statuses to a separate handler. In the code, `isMyShare` is true when the sharer is the local user.

```cpp
void onUserShareStatusChanged(
    IZoomVideoSDKShareHelper* pShareHelper,
    IZoomVideoSDKUser* pUser,
    IZoomVideoSDKShareAction* pShareAction) override 
{
    if (!pShareAction || !pUser) return;

    ZoomVideoSDKShareStatus status = pShareAction->getShareStatus();
    ZoomVideoSDKShareType type = pShareAction->getShareType();

    IZoomVideoSDKSession* session = sdk_->getSessionInfo();
    IZoomVideoSDKUser* myself = session ? session->getMyself() : nullptr;
    bool isMyShare = (pUser == myself);

    switch (status) {
        case ZoomVideoSDKShareStatus_Start:
            HandleShareStart(pShareAction, pUser, type, isMyShare);
            break;
        case ZoomVideoSDKShareStatus_Resume:
            HandleShareResume(pShareAction, pUser);
            break;
        case ZoomVideoSDKShareStatus_Pause:
            HandleSharePause(pShareAction, pUser);
            break;
        case ZoomVideoSDKShareStatus_Stop:
            HandleShareStop(pShareAction, pUser);
            break;
    }
}
```